**Pre-launch checklist: `ant` in CI with Workload Identity Federation**

Interactive login is meant for development on your own machine. Non-interactive workloads such as CI jobs, servers and containers use Workload Identity Federation to authenticate to the Claude API. Work through these checks before a pipeline that runs the `ant` CLI goes live.

**Does the federation rule need a workspace ID?** If it does, exporting `ANTHROPIC_WORKSPACE_ID` is not enough, because without a profile `ant` does not pass that variable into the exchange. Put `workspace_id` in a federation profile, meaning a named `ant` configuration used for federation, and point `ANTHROPIC_PROFILE` at it.

```sh
export ANTHROPIC_PROFILE=ci-federation
ant auth status
```

**Does that profile exist on the runner?** Confirm it with `ant profile list`. The result of a missing or misspelled name depends on the tool:

- `ant` 2.17.0 and later fails with an error, unless `ANTHROPIC_API_KEY` or `ANTHROPIC_AUTH_TOKEN` is set.
- `ant` before 2.17.0 passes over the name silently and makes no attempt to use the active profile. When no key, token, federation or platform settings remain, the call leaves with no credential at all.
- Current Anthropic SDKs raise an error instead of moving on to another credential.
- The TypeScript and PHP SDKs, each before 1.0, skip the missing profile.

**Do the CLI steps and SDK steps agree?** A job that combines an older `ant` with a current SDK can show two different symptoms for one typo: silence about the profile from the CLI and an error from the SDK.

**Is the status output read, not scripted?** `ant auth status` shows which credential source and profile won, but its exit code is not a health check.